# The AgentCore Execution Role in the Long-Horizon Coding Agent Demo

In the Long-Horizon Coding Agent demo, the archived repository anthropics/riv2025-long-horizon-coding-agent-demo, several setup problems centre on one IAM role: the AgentCore execution role, written `<ROLE_NAME>` in the project's LEARNINGS.md.

The first problem is existence. The CDK stack receives the role's name through `-c agentCoreRoleName=<ROLE_NAME>` and attaches policies to it, yet a fresh AWS account does not contain the role. LEARNINGS.md reports that the first deploy failed on this point and that rolling back left an orphaned ECR repository.

Trust comes second. When the role is created manually, its trust policy must let the service principal `bedrock-agentcore.amazonaws.com` perform `sts:AssumeRole`, so that the AgentCore service can assume it.

The third problem is access to ECR, the registry where the demo's Docker image is pushed. The role had no ECR read permissions, and the CDK stack does not grant them automatically. Consequently `create-agent-runtime` failed with `ValidationException: Access denied while validating ECR URI`. The workaround is an inline policy added to the role by hand:

```json
{
  "Version": "2012-10-17",
  "Statement": [{
    "Effect": "Allow",
    "Action": [
      "ecr:GetAuthorizationToken",
      "ecr:BatchGetImage",
      "ecr:GetDownloadUrlForLayer"
    ],
    "Resource": "*"
  }]
}
```

The `create-agent-runtime` call belongs to the AWS CLI group `aws bedrock-agentcore-control`, alongside `update-agent-runtime` and `get-agent-runtime`. LEARNINGS.md recommends these commands for all runtime management as the workaround for the broken `agentcore` CLI. The demo's Makefile targets, including `make deploy-infra` and `make update-runtime-env`, use the AWS CLI already, so the broken tool matters only for ad-hoc commands.